The Anthropic Python SDK, installed as the `anthropic` package, generally follows Semantic Versioning (SemVer), the convention that numbers releases as major, minor and patch versions. Its adherence has stated exceptions: certain backward-incompatible changes may be released as minor versions. A developer who calls the Claude API through this package therefore cannot treat a minor upgrade as a guarantee of full backward compatibility.